A Stable extension to the Model Context Protocol (MCP) is published as revisions keyed to core protocol revisions, in paths such as `specification/stable/<name>/2026-07-28/`. After a revision is published, it is immutable. New changes accumulate in a `draft/` directory and take effect only when a new core protocol revision arrives. For any pair of peers, the extension behaves as defined for the protocol revision that those two peers negotiate.